**Q: I clicked the Skilljar import banner in Claude Academy last week and now it's vanished. Did the import get undone? And where did my courses end up?**

A missing banner after an import is expected. Once you've brought your anthropic.skilljar.com progress into Claude Academy, the "Import your Skilljar progress" banner doesn't come back.

Your imported courses are on the Your learning page in Claude Academy. Certificates from Skilljar appear as completion badges with their original dates. If you had an unfinished course, remember that your place inside it doesn't carry over in the import.